**Q: I'm new to plugins and curious what the sample command in Anthropic's example-plugin actually asks Claude to do once someone runs it.**

The example-command skill, stored at `plugins/example-plugin/skills/example-command/SKILL.md` in the anthropics/claude-plugins-official repository, gives Claude three steps to follow when it is invoked in Claude Code:

```markdown
When this skill is invoked:

1. Parse the arguments provided by the user
2. Perform the requested action using allowed tools
3. Report results back to the user
```

So Claude first parses the user's arguments, then carries out the requested action, and finally reports the results. The skill's pre-approved tools are set in its frontmatter as `allowed-tools: [Read, Glob, Grep, Bash]`.